The "Prompt engineering" module of the Claude Academy course "Claude with Amazon Bedrock" has 6 lessons on writing prompts that work. It focuses on three areas: prompting strategies, evaluation frameworks, and systematic testing approaches. The course it belongs to teaches developers to use Claude models through the AWS Bedrock API.